Lena maintains a large monorepo and keeps long Claude Code sessions open during refactors. The automatic summarizing of her conversation doesn't arrive when she would like, so she has been watching her usage and triggering summaries by hand at her preferred moment.

The `/autocompact` command removes that chore. It takes a token count and sets how full the context window gets before the automatic compaction pass runs. Compaction is the step in which Claude Code replaces the conversation with a structured summary. Lena can type:

```
/autocompact 500k
```

A lower count makes Claude Code compact earlier, and a higher count makes it compact later. Without her setting, the point where the automatic pass runs depends on her model and configuration.